**The MCP transition calendar**

The transition calendar starts the new Model Context Protocol (MCP) release cycle under SEP-3398, a process proposal accepted 2026-10-14. Within two weeks of adoption, Core Maintainers select the initial primary and secondary release managers, who publish the calendar, review meetings, and exact freeze, beta, and release deadlines. The calendar opens the first review window when the process becomes operational and closes it at the March release's calculated soft freeze, the cutoff by which included proposals must be Final and merged. Only meetings allowing the full agenda lead time and voting period are scheduled.